Where should testing begin? A subtitle-condensing service on the Claude API is leaving an older Claude model, and its engineer plans to start with the smallest new model because its tokens look cheapest.

An eval-driven cost search arranges candidates as a grid of cells, each one a model tier at an effort level, and enters at the opposite end: the highest cost-plausible new-generation tier at low effort. From that corner, a pass prunes in one direction and a fail prunes in the other, while a fail at the bottom-left leaves two uphill directions. Two cells sit outside the grid. The frontier tier at low effort is an extension above it, probed only after a fail. The old model at low effort lies below it as the round-0 diagnostic, run before the grid spends anything.